**What an orchestration mode is on the Claude API**

An orchestration mode is a switch that a developer builds at the session level of an agent running on the Claude API. With the switch on, the model is directed to give every substantive request maximum thoroughness: it scouts the task on its own first, then by default splits the work among parallel subagents. With the switch off, the orchestration tool remains available, but its use goes back to being opted into request by request.

No API parameter enables this behavior. The mode is assembled from three documented pieces:

1. An effort level for the requests.
2. A mode reminder, delivered as a mid-conversation system message, which tells the model that the mode is active.
3. Standing consent, written into the description of the orchestration tool.

The effort piece is an ordinary documented value such as `xhigh`. Nothing hidden sits above the documented effort levels, so the mode does not unlock a secret tier. Anthropic's example sets effort at the top level of each request, and that placement requires no beta header.

Standing consent is the piece that changes the default. The tool's description says that, for as long as the mode is on, the model should write and run a workflow for each substantive task and should not ask permission first.

The price of this thoroughness is token usage. One user request can launch many subagent conversations, so fan-out multiplies consumption, and the mode belongs on work that is worth the expense. Because the reminder is a mid-conversation system message, the pattern also depends on a model and platform that support those messages.